Session budgets in Claude Managed Agents (beta) stop new work from starting once a session with async tools reaches the cap. No new call runs from that point. The first new call that a script makes comes back to the script as an error. Should the script then make a further call, the server ends the script, but only once the calls that the script already has open have their results.